Design systems that have already moved out of the standalone Claude Design site turn read-only there at a specific point, which depends on the organization. The trigger is the arrival of Move to Claude, the option for moving projects into Claude, at the user's organization. When Anthropic published its changelog entry on December 1, 2026, paid plans were receiving that option in a staged rollout.